**Where the November 2026 Claude products run and what one of them needs**

Web, desktop, and mobile are all supported by the three products Anthropic announced on November 10, 2026: Claude Whiteboards, Claude Sheets, and Claude Data. A data connector, with a warehouse or a CRM given as examples, is also required for the product that answers questions about company data and builds dashboards, which is Claude Data.